A support product opens a new session each time a customer asks for help, and its developers want to know how fast that can go. Starting a session is a create request, the same class as making a new agent or a new environment. In Claude Managed Agents, currently a beta feature, that class is governed by the create-endpoint rate limit, which permits 300 requests per minute per organization. The organization's usage-tier rate limits and spend limits are further constraints.